**What a sandboxed command can reach in Claude Code**

Bash sandboxing is a Claude Code feature that puts operating-system limits on the shell commands Claude runs. The operating system restricts where those commands may write files and which network hosts they may contact. Before any sandbox setting is changed, a sandboxed command has different amounts of access in four areas.

*Writing* is narrow. A sandboxed command can write in your working directories, in a temporary folder at `$TMPDIR`, and in some other folders.

*Reading* is broad. Most files that you can read on the computer running Claude Code are readable by the command too, and that includes credential files such as `~/.npmrc` and `~/.kube/config`. Only some common credential locations are hidden.

*Environment variables* are visible. The command sees Claude Code's environment, so a secret such as `GITHUB_TOKEN` is available to it if you exported that variable.

*Network access* depends on an allowed list of hosts. A host is a website or server named by its domain, such as `example.com`. The list starts empty. A host that isn't on the list is not automatically refused: your permission mode decides whether you are asked, the command connects, or the connection is blocked.

The defaults are therefore uneven. Writes and connections are the two things the feature limits from the start, while reads and environment variables stay mostly open. A developer who exports `GITHUB_TOKEN` and keeps a Kubernetes configuration in `~/.kube/config` should expect a sandboxed command to be able to see both. What that command cannot do by default is write outside the permitted folders, and any connection it attempts to an unlisted host is settled by the permission mode.